`domino-apps`, a component of the Domino Data Lab plugin for Claude, is about deploying web applications to Domino Data Lab. The marketplace listing credits it with expertise in React apps that use Vite and sit behind Domino's reverse proxy. Its topics include configuration of the `app.sh` file, port configuration, base path handling for SPAs (single-page applications), and CI/CD.